A data engineer's inventory agent reports exactly 100 CSV files in a directory that he knows holds many more. The same round number appears on every run.

He has hit a limit of the `Glob` tool, which matches file paths against a pattern in the Claude Agent SDK for Python. Results are truncated at 100 files, and the output's `truncated` boolean says when that happened. The optional `totalMatches` gives the number of matching files before truncation, and the optional `countIsComplete` says whether that total is exact. When `countIsComplete` is False, `totalMatches` is only a lower bound. Both keys require Claude Code v2.1.191 or later.

```python
def describe(output: dict) -> str:
    total = output.get("totalMatches")
    if not output["truncated"] or total is None:
        return f"{output['numFiles']} returned"
    prefix = "exactly" if output.get("countIsComplete") else "at least"
    return f"{prefix} {total} matches"
```